One provider block suffices when a Terraform configuration only sets up a team's workspace, service account, issuer and rule on the Claude API; you sign in with `ant auth login --profile admin --scope org:admin` and apply. Things change if that configuration additionally manages Managed Agents resources in an already existing workspace. Only then does the Anthropic Terraform provider need a second block, distinguished by an `alias`, for the organization resources.